A computational biologist trains several models one after another in a single session and wants to free the graphics card between them and see how much of its memory is in use. The environment reference in the scvi-tools skill of Anthropic's Bio-Research plugin handles GPU memory management with three PyTorch calls:

```python
import torch

# Clear GPU cache between models
torch.cuda.empty_cache()

# Monitor memory usage
print(f"Allocated: {torch.cuda.memory_allocated() / 1e9:.2f} GB")
print(f"Cached: {torch.cuda.memory_reserved() / 1e9:.2f} GB")
```

`torch.cuda.empty_cache()` clears the GPU cache, and the reference places it between models. The other two calls are for monitoring: `torch.cuda.memory_allocated()` reports allocated memory, and `torch.cuda.memory_reserved()` reports the figure that the reference labels as cached. Each value is divided by 1e9 and printed in GB with two decimal places.